Late at night, Jonah stares at a practice memo that he knows is muddled, and he would like someone simply to fix it. He runs this skill from the Law Student Plugin in Anthropic's claude-for-legal repository, giving it a file path or pasted text:

```
/law-student:legal-writing [path-or-paste]
```

The skill reads any draft, gives structural feedback and tells him what is weak. It will not rewrite the memo. The plugin's README calls legal-writing the strictest of its learning-mode skills, the ones deliberately built not to write the work for the student, and describes it as one that "never rewrites, ever." If Jonah asks for a rewrite anyway, he receives a polite refusal plus an offer of more specific structural feedback. The README says "This is a feature," since the point is to learn by doing.